**Where the settings are when a page opens instead of a dialog**

Someone setting up a cloud scheduled task for Claude Code at claude.ai/code/routines may get a whole page rather than a dialog. Repositories, environment, model and any available effort level are then picked inside the **Instructions** box, alongside the prompt. Choosing among **Schedule**, **GitHub event** and **API** happens under **Select a trigger**, and **Add another trigger** attaches more than one. All connected connectors start out included under **Connectors**, so trim the unneeded ones. Together with **Name**, these fields make up the **New scheduled task** page. These tasks were previously called routines and are in research preview.